The `trajectory/` folder of an eval hill-climbing working directory contains `scores.tsv`, a table produced by the report builder. Both versions of the builder, full and lite, generate it. For each eval case of the Claude-powered app, it gives the mean of the primary metric, and every round of the loop has its own column. It is derived output, not a file that the eval run writes.